**Q:** Added bash, read and grep to my mental checklist for a Claude Managed Agents setup. What's the shortest config that gets the built-ins working?

**A:** One entry. When you create the agent, put an object with `"type": "agent_toolset_20260401"` in its `tools` array. That type names the built-in toolset of Claude Managed Agents (beta), and every tool in it is enabled by default once the toolset is included. In the Python SDK:

```python
agent = client.beta.agents.create(
    name="Log Analyst",
    model="claude-opus-5-6",
    tools=[{"type": "agent_toolset_20260401"}],
)
```

The default is broader than your checklist: this agent gets all the built-in tools, not just those three. On Amazon Bedrock, the web fetch and web search tools are not available.